An analyst covering a Fortune 500 company gains little from a line like "provides financial data to institutions." The S&P Global tear-sheet skill offers this alternative: "Reshaping its portfolio toward higher-margin data and analytics businesses, with a pending Mobility spin-off and aggressive AI investment through its Kensho subsidiary." Widely covered companies are to be introduced through what is changing, while lesser-known ones may get a short sentence on what they do before the thesis-relevant points. The guidance governs the Business Description on the Equity Research Tear Sheet.